**The `'healthcare'` entry in the Financial Analyzer's `BENCHMARKS`**

`'healthcare'` is the entry that the Claude Cookbook's custom skills notebook adds to the `BENCHMARKS` dictionary in `interpret_ratios.py`, a Python script inside its Financial Analyzer custom skill for Claude. The entry extends the skill to a new industry. It rates `current_ratio`, `debt_to_equity`, `roe` and `gross_margin` as excellent, good, acceptable or poor, and rates `pe_ratio` as undervalued, fair, growth or expensive.

```python
'healthcare': {
    'current_ratio': {'excellent': 2.3, 'good': 1.8, 'acceptable': 1.4, 'poor': 1.0},
    'debt_to_equity': {'excellent': 0.3, 'good': 0.6, 'acceptable': 1.0, 'poor': 1.8},
    'roe': {'excellent': 0.22, 'good': 0.16, 'acceptable': 0.11, 'poor': 0.07},
    'gross_margin': {'excellent': 0.65, 'good': 0.45, 'acceptable': 0.30, 'poor': 0.20},
    'pe_ratio': {'undervalued': 18, 'fair': 28, 'growth': 40, 'expensive': 55}
}
```